A person who wants Claude to work with their own health records can find a plugin for that purpose in the Claude marketplace. Its name is HealthEx. The marketplace listing names two things that the link between Claude and those records makes possible: personalized insights and proactive health management. Both come, in the listing's words, "through secure data access." These descriptions are the claims of the HealthEx listing itself.